Priya has just taken over her company's correspondence with Anthropic about flagged messages. The company runs several organizations on the Claude platform, and she wants one view of everything Anthropic has sent for review, with the latest items on top.

The List Review Cases endpoint of the Claude platform's beta Compliance API gives her that view:

```
GET /v1/compliance/review/cases
```

One call covers the review cases of every organization that her API key can reach, so she does not need to query each organization separately. The default order is newest first. She should expect finished work in the results too, because the endpoint returns open and closed cases together unless `status` is set. To see only one kind, she sets `status`.